**Q: Oops, I just submitted a Claude batch with the wrong prompt. Can I stop it from my TypeScript code, or am I stuck waiting?**

You can cancel it. The TypeScript SDK, `@anthropic-ai/sdk`, provides `client.messages.batches.cancel()` for the Claude Message Batches API, and it takes the `id` of the batch. In this snippet `client` is your `Anthropic` instance and `messageBatch` is the object that `client.messages.batches.create()` returned:

```typescript
const cancelled = await client.messages.batches.cancel(messageBatch.id);
console.log(`Status: ${cancelled.processing_status}`); // "canceling"
```

The call returns the batch object with `processing_status` set to `"canceling"`. Don't mix that up with `canceled`, which is a value of `result.result.type` on individual results when you read a batch's output.